An analyst at a small investment firm spends her mornings reading up on companies before meetings, and she wants to know whether Claude has an add-on meant for financial research. A colleague tells her to check that whatever she picks is the provider's own release.

The Bigdata.com plugin, listed in the Claude plugin marketplace on claude.com, matches both points. Its listing calls it the "Official Bigdata.com plugin providing financial research, analytics, and intelligence tools powered by Bigdata MCP." That description names three kinds of tools (financial research, analytics and intelligence) and identifies Bigdata MCP as what powers them. The word "official" is the listing's own description of the plugin.

To look it over, she opens https://claude.com/marketplace/plugins/bigdata-com, which has an install option and a "View source" link for the plugin's source.